# Troubleshooting: Approvals, Missing Messages, and Failures in Claude Code Agent Teams

These entries apply to agent teams in Claude Code, where a lead session coordinates teammate sessions. Agent teams are experimental and require `CLAUDE_CODE_EXPERIMENTAL_AGENT_TEAMS=1` in settings.json or the environment.

**A permission prompt is still waiting after another agent said "approved."**
This is expected. A message sent with `SendMessage`, the tool that agents use to message each other, cannot answer a permission prompt for you. That holds whether the sender is a teammate or another Claude Code session that you run. Answer the prompt where it appears: in the lead session, or in the pane of a split-pane teammate (a teammate shown in its own pane).

**In auto mode, a teammate passed along "the user approved this," and it did not count.**
The auto mode classifier handles an approval claim that arrives through another agent as untrusted input. It does not accept the relayed claim as confirmation from you.

**A message, or a shutdown request, never arrived.**
Check whether auto mode is on. There the classifier reviews `SendMessage` messages ahead of delivery, and structured protocol messages such as a shutdown request are included. Claude Code does not deliver a message that the classifier blocks. The review has gaps: certain messages bypass it, and you should learn which before counting on it.

**You can't tell whether a teammate finished or failed.**
Look at what the lead received. A teammate that completes its work and stops sends the lead an automatic idle notification that contains its final answer. When a teammate's turn ends on an API error, the lead is notified that the teammate failed, and the notification carries the error text.